**Only eight production MCP tunnels, yet claude.ai refuses another (Claude Enterprise)**

*I count eight tunnels that we really use, plus two leftovers from the research preview. Why am I seeing "Limit of 10 tunnels reached"?*

The two leftovers are being counted. A Claude Enterprise organization can have at most 10 MCP tunnels, and claude.ai shows "Limit of 10 tunnels reached" at that maximum. Every tunnel that isn't archived goes into the total, including each research preview tunnel in claude.ai, so eight plus two fills the allowance. Whether anyone still uses a tunnel makes no difference to the count. Archived tunnels are left out of it, so archiving a tunnel that you no longer need brings the organization back under the limit.